**Do people at Zapier review everything Claude Cowork produces equally closely?**

No. Larisa Cavallaro, an AI Automation Engineer at Zapier, told Anthropic that "Trust is task-dependent." People relax the review loop for familiar work and keep it for anything novel or high-stakes. She also named a mistake that affects output quality: after underestimating scope, the second error people make is being vague about the output. Her advice is to tell Cowork exactly what you need to do with the result, not just what to produce. Given that, she said, it returns something far more useful than you expected.